Support for `browser_toolset_20260801`, the Claude API's browser use tool, depends on the model and on where the agent runs. The tool lets Claude drive a browser that your application operates. It runs on these models:

- Claude Opus 4.8 and later
- Sonnet 5 and later
- Haiku 5.5
- Fable and Mythos models

Managed Agents is excluded: the tool isn't available there.